**Extra parameters are rejected, not ignored**

A shared HTTP helper that appends its own query parameter to every call will break requests to the Claude Enterprise Plugins API, because an endpoint refuses any query parameter it does not recognize. Invalid input is refused in the same way, and so is an operation attempted on a plugin or marketplace to which it does not apply. All three cases produce status `400`.